**BM25 results for "What happened with INC-2023-Q4-011?"**

BM25 (Best Match 25) lexical search put the sections containing the incident ID first in the example from Claude Academy's course "Building with the Claude API". The Python call was made on a `BM25Index` store:

```python
results = store.search("What happened with INC-2023-Q4-011?", 3)
```

The Software Engineering section came first with a distance of about 0.27, followed by Cybersecurity Analysis at 0.33. Both contain the ID. The Methodology section came last at 0.94.